**Which package version does a Node.js proxy need?**

Version choice matters when a Node.js program reaches the Claude API by way of a proxy. The Anthropic TypeScript SDK uses the runtime's built-in `fetch`, and on Node.js 22 and 24 that function is incompatible with the `ProxyAgent` shipped in `undici` 8. Running `npm install undici@7` gets the version to use. With a proxy listening at `http://localhost:8888`, the client is set up like this:

```typescript
import * as undici from "undici";

const proxyAgent = new undici.ProxyAgent("http://localhost:8888");
const client = new Anthropic({ fetchOptions: { dispatcher: proxyAgent } });
```

The setting that carries the agent is `fetchOptions.dispatcher`.